`webhook-id` is the header to use as the record key when an Inference hooks AI security server stores its verdicts. That server is the HTTPS service Anthropic calls for an allow or deny decision on governed requests, and the feature is limited to Claude Enterprise organizations. The header is unique for each delivery and is reused by a connection-failure retry, so records keyed on it stay at one per delivery.